# Five mistaken beliefs about Enterprise Frontier Safeguards

Each claim below is wrong about Enterprise Frontier Safeguards (EFS), the beta Zero Data Retention (ZDR) offering for eligible organizations that use Claude's most capable models.

**"Encrypted storage at Anthropic counts as EFS."** It doesn't. On Anthropic-managed storage, Anthropic keeps encrypted copies of a workspace's prompts and responses, and for that reason such a workspace isn't on EFS. The customer has to supply its own bucket.

**"EFS is a paid add-on with different limits."** Anthropic charges nothing for it, and model behavior, API pricing, and rate limits are unaffected. The bill that does arrive is the cloud provider's usual one for the storage, which includes reads, writes, and data egress.

**"Zero retention makes it suitable for health data."** EFS is not a HIPAA-eligible service, and a Business Associate Agreement (BAA) does not cover it. Protected health information (PHI) must never be sent to a workspace that uses EFS.

**"A signed BAA lifts the PHI restriction."** On Claude Platform, accepting the EFS terms gives access only to organizations that don't process PHI, with or without a BAA. On Amazon Bedrock and on Claude Models on Google Cloud (Google managed), EFS is not currently available to a customer that has a BAA.

**"A company with a BAA and Legacy ZDR just declares itself free of PHI."** A company holding both should set up EFS in a new organization. It should not confirm that its current organization is free of PHI, whether in the Verification Portal or through its account team.